**Q: Everyone on my Enterprise team picks up Claude Code sessions on their phones, but I get "Remote Control is disabled by your organization's policy". Why only me?**

Your roles may be the reason, if your Enterprise organization manages your access with custom roles. Remote Control takes two permissions together: the cloud sessions permission and the **Claude Code remote control** permission. Lacking either one produces that message for you while colleagues who hold both are unaffected. Ask an Owner to check whether your roles include the pair. The Owner can add whatever is missing under **Organization settings > Roles**, at claude.ai/admin-settings/roles.